Dana coaches an amateur rowing crew and wants matching gear before the spring regatta. She has no design software and no patience for emailing print shops back and forth. She already uses Claude and wonders whether she could work out the design by talking it through there.

Merch Maker is built for that. It is a plugin listed on the Claude marketplace at claude.com/marketplace/plugins/merch-maker, under the tagline "Turn an idea into merch". Its listing says it designs custom merch with the user right in the chat, so the design work takes place inside the conversation. Dana can open that marketplace page and use the "Add to Claude" link to add the plugin, then describe the gear her crew needs.